A progress log with one line for a run's start, one per phase and one for its ending needs only three event types in Claude Managed Agents (beta). A workflow run executes a multi-agent program that the agent wrote. Its ID, name and phase list come from `workflow_run.created`, the starting phase from `workflow_run.phase_started`, and `result.type` from `workflow_run.status_ended`. A phase event's ID isn't guaranteed to be in `phases`, so Python code falls back with `phase_names.get(key, phase_id)`.

```python
open_runs: dict[str, str] = {}
phase_names: dict[tuple[str, str], str] = {}

for event in stream:
    if event.type == "workflow_run.created":
        open_runs[event.workflow_run_id] = event.name
        for phase in event.phases:
            phase_names[event.workflow_run_id, phase.id] = phase.name
        print(f"Run started: {event.name}")
    elif event.type == "workflow_run.phase_started":
        phase_id = event.workflow_run_phase_id
        key = (event.workflow_run_id, phase_id)
        print(f"  Phase: {phase_names.get(key, phase_id)}")
    elif event.type == "workflow_run.status_ended":
        name = open_runs.pop(event.workflow_run_id, event.workflow_run_id)
        print(f"Run ended: {name} ({event.result.type})")
```